# Threat model: an agent that summarizes third-party tool output

**System.** An agent in Claude Managed Agents (beta) runs in a cloud sandbox with `limited` networking. It reads output from third-party tools and has working files in the sandbox. The environment preinstalls nothing through `packages`, but `allow_package_managers` was copied over as `true` from another configuration.

**Entry point.** The tool output is untrusted. It may contain a prompt injection, which is text written to change what the agent does next.

**Exit paths.** The flag adds public hosts from ten ecosystems to those in `allowed_hosts`: code hosting, containers, Ubuntu (apt), Python, Node.js, Go, Rust, Java, Ruby and PHP. Anthropic curates the set and can alter it. A sample:

| Ecosystem | Example hosts |
| --- | --- |
| Code hosting | `github.com`, `gitlab.com`, `bitbucket.org` |
| Containers | `registry-1.docker.io`, `ghcr.io` |
| Python | `pypi.org`, `files.pythonhosted.org` |
| Node.js | `registry.npmjs.org`, `registry.yarnpkg.com`, `nodejs.org` |
| Rust, Ruby, PHP | `crates.io`, `rubygems.org`, `packagist.org` |
| Java, apt | `repo1.maven.org`, `archive.ubuntu.com` |

The sandbox can send uploads to these hosts as well as downloads, so a successful injection could move files out through one of them. Go's module services are narrower and accept only some `GET` and `HEAD` requests.

**Mitigation A.** Because no `packages` are specified, return `allow_package_managers` to its default of `false` and keep `allowed_hosts` to the hosts the agent needs. An environment that does specify `packages` cannot take this step, since it must have the flag on.

**Mitigation B.** Set the permission policy of the `bash` tool to `always_ask` or `auto` in place of the toolset default, `always_allow`, which runs commands without approval.

**Residual risk.** Both steps reduce the exposure. Hosts left in `allowed_hosts` still accept any request.